"It's simply night and day" is how one accounting partner compared Claude with every other foundation model his firm had tested on Amazon Bedrock. He credited Claude with far fewer hallucinations and significantly better output, and called it the consistent top performer. This is the view of AJ Yawn of Armanino LLP, quoted in an Anthropic case study in which he also praises the Claude 3 model family.